**Q: My version, model, and account all meet the requirements, yet Claude Code's Code Mode won't start. Could a setting be blocking it?**

Yes. Code Mode is an experimental Claude Code feature in which Claude writes JavaScript that makes several tool calls in one step, and it can't start while some settings are on. One example is an API key helper on a direct connection to Anthropic, so check whether you have one configured. That helper is only one of the blocking settings. You can tell that Code Mode started when this line appears near the top of the session:

```text
Code Mode (experimental) is on · this session can be resumed only with Code Mode on
```